Persona Identities, also called Persona, is Anthropic's verification partner for identity and business verification on Claude. Anthropic selected Persona on three grounds: the strength of its technology, its privacy controls, and its security safeguards. When a Claude user submits a government-issued photo ID and a selfie during verification, Persona is the company that collects and holds them.